**Does it matter who hosts my Microsoft Foundry deployment if I need Claude to respond without thinking first? I thought Foundry was a single offering.**

It matters, because the two hosting options list different models for turning off thinking on the Messages API. Microsoft Foundry (hosted on Azure) has the shortest list of any platform, at six models: Claude Opus 4.8, Claude Sonnet 5 and Claude Haiku 4.5, along with Claude Opus 5, Claude Haiku 5.5 and Claude Sonnet 5.5 at `high` effort or lower only. Microsoft Foundry (hosted on Anthropic) covers those six and four more, namely Claude Opus 4.7, Opus 4.6, Opus 4.5 and Sonnet 4.6. Those four aren't listed for the Azure-hosted option.